**Can my company call the Claude Tag API on any plan, and is it stable yet?**

Not on any plan: the Claude Tag API is available only to Claude Enterprise organizations. It is also still a beta feature, identified by this beta header value:

```
experimental-claude-tag-2026-10-21
```

In the Python SDK, the calls sit under the beta namespace, `client.beta.organization.claude_tag`. An Enterprise admin can use the API to read which Claude Tag settings apply in each Slack channel, see where each value originates, and find where Bundles (named sets of access such as connectors and repositories) are attached. If your organization is not on Claude Enterprise, those API audits are not open to you.